A stationery wholesaler is filling in a bid for a Chilean public tender and hesitates over the price for one line, printer paper. He does not know whether his figure is too high or what buyers usually pay.

His questions match `masnet-mercado-y-precios`, one of the skills in the Masnet plugin for Claude. It analyzes prices and the market of Chile's public procurement using Masnet. The skill's description lists the kinds of question it is for: what price to bid on a line, whether the person's price is competitive, and how much is paid for a product. He could ask all three about printer paper in one conversation before settling on the number for that line.